Serving an Opus, Sonnet or Haiku model to customers on AWS under Enterprise Frontier Safeguards (EFS) narrows the platform choice. EFS, in beta for customer traffic through the Messages API, stores safety data in a bucket that the company or customer holds. Amazon Bedrock (bedrock-runtime) lists none of those three families; its EFS support consists of Claude Fable 5, 5.1 and 5.2. The AWS offering whose EFS listing says "All models" is Claude Platform on AWS.